**Q: Where can I use Managed Agents memory stores? Are they GA, and do they work with self-hosted environments everywhere?**

Memory stores, which let a Claude Managed Agents agent keep text documents across sessions, are in beta on all four platforms that offer them:

- Claude API
- Amazon Bedrock
- Claude Platform on AWS
- Claude Models on Google Cloud (Anthropic managed)

Self-hosted support is not universal. A session on a self-hosted environment can't attach memory stores on Claude Platform on AWS, and Claude Models on Google Cloud (Anthropic managed) doesn't support them for such sessions either. If you deploy on one of those two platforms, you can't pair a self-hosted environment with a memory store.